**Matching a use case to an MCP server type**

A Claude Code plugin that needs real-time, two-way communication with its Model Context Protocol (MCP) server should use WebSocket. One that integrates a REST API authenticated by token fits HTTP. For a hosted service that uses OAuth, the choice is SSE, short for server-sent events. If the server is local, custom-written or packaged on NPM, stdio (standard input/output) is the match. This mapping is the closing recommendation of `server-types.md` in the mcp-integration skill of plugin-dev, found in anthropics/claude-plugins-official.